Location scouts at a film production company request flights in chat, and the search function crashes on values like `"two"` for a headcount. Strict tool use on the Claude API suits this, because the parameters must match the schema exactly. In the Python SDK, set `"strict": True` beside the tool's name:

```python
client = anthropic.Anthropic()
response = client.messages.create(
    model="claude-opus-5-6",
    max_tokens=1024,
    messages=[{"role": "user", "content": "Find flights to Lisbon on June 1, 2026"}],
    tools=[{
        "name": "search_flights",
        "strict": True,
        "input_schema": {
            "type": "object",
            "properties": {
                "destination": {"type": "string"},
                "departure_date": {"type": "string", "format": "date"},
                "passengers": {"type": "integer", "enum": [1, 2, 3, 4, 5, 6, 7, 8, 9, 10]},
            },
            "required": ["destination", "departure_date"],
            "additionalProperties": False,
        },
    }],
)
```

Destination and date are mandatory. `passengers` may be left out, but when present it is an integer between 1 and 10, and unlisted properties aren't allowed. The input follows this schema when the stop reason is `tool_use`, so check that before calling the search function.